Journalists using a council-meeting research tool load years of transcripts into one request. The upload screen promises room for 700,000 words, a figure the developer worked out on an older Claude model, and he is now switching to a model on the current tokenizer.

The promise needs revising. A tokenizer is what splits text into the tokens that a context window counts. The current Claude tokenizer was introduced with Claude Opus 4.7, and on it 1M tokens is roughly 555k words, or about 2.5M Unicode characters. Models before it fit about 750k words in 1M tokens. A 700,000-word archive sat under the older estimate but exceeds the current one, even though the window is still 1M tokens. He should lower the on-screen limit to below roughly 555k words, treating both numbers as approximations.